**I keep my workflow scripts in a shared folder outside my project. I assumed I could just give Claude Code the path and it would run one. Is that enough?**

Not by itself. Claude can launch a dynamic workflow, the JavaScript script that orchestrates subagents in Claude Code, only from a file the session already has permission to read. A script sitting outside your working directory needs that access granted before the run.

You have two ways to grant it: add the script's directory with the `/add-dir` command, or set up a Read allow rule that covers it. Do one of those first, then ask Claude to start the workflow from that file.